Five steps take an Electron app to a minimal Zoom Meeting SDK integration. Work starts with bringing in the Meeting SDK Electron package along with its native artifacts, and continues with wiring preload and main process APIs so the SDK can be invoked. Third is a secure backend endpoint that generates the JSON Web Token (JWT). App-level lifecycle handlers for init, auth and join come fourth, and structured logging around SDK callbacks and error codes comes last. The partner-built Zoom plugin in Anthropic's knowledge-work-plugins repository gives this sequence as the "Minimal setup checklist" of its Electron Setup Guide.